**True or false? Four claims about making Claude applications faster**

**"Time to first output stops as soon as Claude begins thinking."** False. Time to first output (TTFT) ends at the first text or tool call that appears after any thinking. The thinking period counts as part of the wait, which makes TTFT the same measure as time to first visible output.

**"A tool call counts as first output, so it should end the clock for a voice assistant too."** False. The general TTFT definition does include tool calls, but voice is an exception. A voice turn is usually judged by when the first text arrives, because a tool call isn't something the caller hears as speech.

**"With a 'No extra cost' limit, fast mode and other paid levers are off the table."** False. In `/claude-api latency-optimize`, that limit means total cost per task stays at or below today's. A paid lever may be tried alongside savings that could pull the total back down, for instance a smaller model or fewer output tokens. Two conditions decide whether the combination counts: the measured total has to be within the limit, and quality has to hold. Only the most promising combinations are worth trying, and they must fit the approved testing budget.

**"A project without an eval can time a change but can't call it a win."** True. An eval is the test that scores answer quality. Lacking one, nobody can tell whether a faster configuration made the answers worse, so the question of how much quality may drop is skipped and the timings are labeled "quality not checked".